**When to adjust thinking**

Thinking is the Claude Platform feature that lets Claude reason before answering, and four situations call for adjusting it. The first is wanting to see how Claude reached an answer. The second is getting shallow answers to hard questions. The third is paying for more reasoning than routine requests need. The fourth is running long agent tasks in which users can't tell what's happening.